An OpenTelemetry tracer provider is the object that the Anthropic PHP SDK (`Anthropic\Client`) relies on to produce spans for Claude API calls. Its registration has a timing rule: it has to happen before the first call that should be traced. In a PHP application, build the provider, register it, and then make the Claude API calls whose spans you want recorded.